Which valve-control function is slowing things down? A developer of greenhouse irrigation software keeps asking that. Her Go service drives a Managed Agents session and uses the SDK's session tool runner, the helper that executes tools for the session. So far she has pasted timing code into every tool.

OpenTelemetry tracing in the Anthropic SDK removes that chore. Besides tracing the requests that her code sends, the Go SDK emits a span (a timed record of one operation) for each tool that its session tool runner runs. Python and TypeScript are the other two SDKs with these session tool spans.

```bash
go get github.com/anthropics/anthropic-sdk-go/v2@latest
go get go.opentelemetry.io/otel/sdk go.opentelemetry.io/otel/exporters/stdout/stdouttrace
```

The second command is needed only if the service lacks the OpenTelemetry SDK. After registering a tracer provider, she starts any spans that a tool creates from the `ctx` that the tool runner passes in, so they nest under the tool span.